**Choosing the permissions of a federated token**

The permissions on a token minted by a Claude API federation rule are written as OAuth scopes separated by spaces. Two values, `workspace:developer` and `workspace:inference`, are available to someone who creates or manages rules with an OAuth token. A rule meant to grant something else, such as `org:admin`, may have to be handled from a Console session. The field that carries these scopes in the beta `POST /v1/organizations/federation_rules` request, and in the returned rule, is `oauth_scope`.